An HR assistant at an architecture studio is told that a departing employee should be taken out of Phished. The note she received gives the person's email address, and she asks a colleague whether Claude, connected to the studio's Phished account, has a way to remove someone on that basis.

The Phished connector for Claude, found in the Claude Marketplace on claude.com, lists two separate tools for removing a recipient from a Phished tenant, the organization's own Phished environment:

```
delete-recipient
delete-recipient-by-email
```

The second tool, `delete-recipient-by-email`, is the one whose name fits her case, since an email address is what she has. The first, `delete-recipient`, is the other listed way to remove a recipient. Both sit beside `create-recipient`, which adds one. The tools come from the Phished MCP server, which Phished describes as connecting directly to the tenant and giving access to all endpoints in its API.